**A short introduction to Claude for Excel**

*Question:* Quick intro video for Claude for Excel? Short on time.

*Answer:* Claude Academy has a tutorial to watch titled "Getting started with Claude in Excel", and it runs 7 minutes. You can find it among the Claude Academy tutorials at https://academy.claude.com/tutorials/getting-started-with-claude-in-excel. The title says "Claude in Excel", but that is the same product as Claude for Excel: the Anthropic product you install to use Claude with Excel workbooks. The tutorial introduces it with the point that Claude understands your entire workbook, from nested formulas to dependencies across multiple tabs.